**Adding a slash command such as `/standup` to Claude Code with a mod**

Giving users a new slash command takes two JavaScript hooks in a Claude Code mod: one to announce the command when the session starts, and one to answer when it is typed. The answering hook is filtered to the command's name, which keeps every other command away from it. Since only the mod defines what `/standup` does, that hook returns its text without calling `next`. The announcement uses `$.command.register` in `session.start`, and the answer comes from `command.run`:

```javascript
on('session.start', async ($, e, next) => {
  await $.command.register({ name: 'standup', description: 'Summarize what changed today', argumentHint: '[days]' })
  return next(e)
})

on('command.run', { command: 'standup' }, async ($, e) => {
  return { text: 'Summary for the last ' + (e.args || '1') + ' day(s): ...' }
})
```